**Our code exchange returned a 5xx while a customer was switching to new scopes in Linked billing. Since it failed, the old connection should still be working, shouldn't it?**

Don't count on that. In Linked billing (a Claude Platform OAuth beta feature), an exchange for a change of scopes ends the customer's earlier connection and makes a new one. When that exchange fails with a 5xx response, the earlier connection may already be gone.

The practical effect is that Claude API requests you bill to this customer are refused until a new code exchange succeeds. To get there, send the customer through approval again with the new scopes, and if that exchange gives `invalid_grant`, unlink them and have them link again.